**Q: Vim mode shows twice in Claude Code, once in my status line and once as `-- INSERT --`. Fix?**

Set `hideVimModeIndicator` to `true` in the `statusLine` setting. This optional field suppresses the built-in `-- INSERT --` text that Claude Code shows below the prompt:

```json
{
  "statusLine": {
    "type": "command",
    "command": "~/.claude/statusline.sh",
    "hideVimModeIndicator": true
  }
}
```

The duplicate appears because your status line script prints `vim.mode` from the JSON session data, while Claude Code also draws its own indicator. The field is intended for that situation: turn it on when your script renders `vim.mode` itself, so the mode is displayed only once. The setting goes in `~/.claude/settings.json` or in project settings, alongside `type` and `command`.